**Causes and fix for `resumption_token_invalid`**

`resumption_token_invalid` points at the token itself. It has two causes: the resumption token is malformed, or Anthropic didn't issue it. Resumable Messages, a Claude Platform beta for resuming unfinished turns, returns the code in `error.details.error_code` of a 400 `invalid_request_error` response. To fix it, send the token unchanged.